`--session-id <id>` tells `claude remote-control` in Claude Code to restore exactly one session after the Remote Control server was stopped. Run it in the same directory:

```
claude remote-control --session-id <id>
```

The command exits when that session ends. Get the ID from the session's URL at claude.ai/code: it is the text following `/code/` and preceding any `?`. If you archived the session in the meantime, this flag unarchives it on Claude Code v2.1.228 or later, and so does `--continue`.